**Foundry gateway wants a bearer token, not `x-api-key`. Can Claude Code do that? And what if my old key variable is still exported?**

Yes. When Claude Code reaches Microsoft Foundry through an LLM gateway, the proxy your organization runs in front of the provider, set `ANTHROPIC_FOUNDRY_AUTH_TOKEN` to the gateway's token. Claude Code transmits that value as an `Authorization: Bearer` header, whereas `ANTHROPIC_FOUNDRY_API_KEY` travels as `x-api-key`.

If both variables have values, `ANTHROPIC_FOUNDRY_AUTH_TOKEN` wins over `ANTHROPIC_FOUNDRY_API_KEY`, so a leftover key doesn't displace the bearer token. You still need `ANTHROPIC_FOUNDRY_BASE_URL` pointing at the gateway and `CLAUDE_CODE_USE_FOUNDRY=1`.